Pino, used as the logger for the Anthropic TypeScript SDK (`@anthropic-ai/sdk`), shows every SDK message only when `"debug"` is set in two places. One is `logLevel` on the client, which makes the SDK send everything. The other is pino's `level`, whose default of `"info"` would hide debug messages. Treat these logs as a debugging aid, since their format and content may change between releases.

```typescript
import pino from "pino";

const logger = pino({ level: "debug" });

const client = new Anthropic({
  logger: logger.child({ name: "Anthropic" }),
  logLevel: "debug"
});
```